"Plan First, Ship Faster: How CodeRabbit Built Agent Orchestration on Claude" lists three things that viewers will learn, and one of them is a practical framework for building orchestration patterns into their own agent workflows. The on-demand webinar presents it alongside a look at CodeRabbit's own orchestration layer on Claude, which turns vague requirements into structured, reviewable plans before coding agents start executing.